**Finding out which reasoning modes a model accepts**

A service that routes Claude API traffic to several Claude models can't treat one reasoning configuration as universal, because each model gives the values its own effect. The Models API helps here: `capabilities.thinking.types` shows which values a model accepts. Those values are used in the request field that controls Claude's reasoning, which is named `thinking`.